**Q: I'm an account exec and my teammate does renewals. Will Salesforce in Claude treat us the same, or do we each need to configure it by hand?**

The plugin adapts to each of you through a setup skill. It runs the first time a user opens Salesforce in Claude, learns that person's role and book of business, and personalizes the plugin's sales skills to them. You and your teammate would each go through it when you first open the plugin, and the 37 Salesforce-built sales skills get tailored accordingly.

Salesforce in Claude is in beta on all paid Claude plans for organizations that Salesforce approves, and your admins need to have enabled it before either of you can turn it on.